Once spans about your Claude traffic land in an observability platform, the settings that control how long they are kept and who can see them belong to that platform. Anthropic isn't the holder of OpenTelemetry data after delivery; the service you picked is. For client-side tracing, the path runs straight from your environment to the exporter you use, and the spans that travel this way are called SDK spans.